Lucía's newly built tool for Claude Desktop installs without complaint but misbehaves on certain requests. She has been reinstalling it repeatedly and changing one line at a time, hoping to stumble on the cause.

Her tool is a desktop extension, a packaged local MCP (Model Context Protocol) server, and Claude Desktop offers logs for debugging it. She enables debug logging in the Claude Desktop settings, reproduces the problem, and then reads the extension logs in the Extensions settings panel. If the trouble turns out to lie in the protocol exchange itself, the MCP debugging guide covers troubleshooting specific to the protocol.